# Worked example: speaking a prompt in Claude for Excel

Priya has a sales workbook open in the desktop version of Excel, with the Claude for M365 add-in beside it. Her organization uses direct Claude authentication rather than a third-party platform. Those two facts matter, because Claude's dictation works only in the desktop applications and only with direct Claude authentication.

**Starting.** She clicks the microphone icon at the right of the chat input. The button highlights and the placeholder switches to "Listening...", which tells her dictation is on.

**Speaking.** She says, "Summarize the quarterly totals by region." Her laptop does not transcribe this sentence. The add-in streams her audio to Anthropic's transcription service, the same infrastructure that dictation in the Claude apps relies on, and the resulting text displays in the composer, the field holding her prompt.

**Ending the first prompt.** The sentence reads correctly, so she presses Enter. That one keystroke both stops dictation and sends the prompt to Claude.

**Ending the second prompt.** For a follow-up she clicks the microphone and dictates, "Now compare the two largest regions." This time she wants to reread the wording first, so she clicks the microphone icon a second time. Listening stops, and the prompt has not been sent.

**What is left afterward.** The audio of her speech is not retained after transcription. The second prompt exists only as text in her composer.

The same clicks and keys apply in the desktop versions of PowerPoint, Word, and Outlook.